Code written for Claude Sonnet 5 or Claude Sonnet 5.5 may have relied on a `high` setting that it never stated, since `high` was what those models used when a request specified nothing. After the model ID changes to `claude-sonnet-5-6`, the same Messages API request gets `medium`. The setting in question governs how much Claude Sonnet 5.6 thinks, and it is called effort, passed as `output_config.effort`.